**Q: I have two accounts on the same site. Can Claude save both? Also, a login I saved vanished right away, and on another site there was no save option at all.**

Claude's saved logins, in beta and rolling out gradually on Pro, Max, and Ultra plans in the US, hold one login per site, so you'll have to pick one of the two accounts.

The vanished login may come from a rejected password. When a site refuses the password, Claude may remove the login you just saved.

The missing option can be expected behavior too. Saved logins may not be available on every site, and where Claude can't save a login, the option to save it doesn't appear.